Quick questions with quick answers make weak material for a preserved-thinking test on the Claude API. The test depends on thinking blocks being sent back in later requests, yet an adaptive-thinking model may skip thinking on a brief turn. A whole capture of such exchanges may therefore contain no reasoning to check. Claude Fable 5.1 running at its default effort is a model that often behaves this way on short turns.